**I'm new to this. If the provider rejects a token while someone is chatting in Claude Desktop on 3P, do they get interrupted?**

By default the app tries to recover without interrupting them. When a running session's credential is rejected, Claude Desktop on 3P runs your credential helper again; that's the executable set in `inferenceCredentialHelper` that prints an inference token. On this run the environment variable `CLAUDE_HELPER_CONTEXT` is `mid-session-refresh`, which tells your script that the user is waiting on a turn and a silent refresh is preferred.

That run is capped at 20 seconds. If the helper exits non-zero, the app treats it as a refresh failure and shows the failure to the user. Setting `inferenceCredentialHelperSilentRefreshEnabled` to `false` turns this automatic re-run off.